academy.claude.com is the address of Claude Academy, where Anthropic publishes its courses on using Claude. A member's record in a single course is called an enrollment. Through the Admin API, Claude Enterprise organizations without HIPAA readiness enabled receive each enrollment as an object, which includes these two identifying fields:

```json
{
  "type": "academy_enrollment",
  "id": "acen_01HXYZABCDEFGH"
}
```

The full object has further fields for the member, the course, the status and the timestamps.